`docker compose up` with `--scale tunnel-client=2` adds a second tunnel client during a connect token switch on a Claude Enterprise MCP tunnel, and that client reads the newly stored token. Capture the existing container ID first and the added one afterward:

```bash
OLD=$(docker compose ps -aq tunnel-client)
docker compose up -d --no-deps --no-recreate --scale tunnel-client=2 tunnel-client
NEW=$(docker compose ps -aq tunnel-client | grep -v "$OLD")
```

Run the lines in the install's deployment directory, in the same shell as the other switch steps. The tunnel must be below its tunnel client limit.